Keeping cost and latency down after a move from Claude Sonnet 5.5 to Claude Sonnet 5.6 on the Claude API is done through effort, since the newer model cannot stop thinking. Starting at `low` is the recommended way to limit what thinking adds. The `"between_tools"` type that turned thinking off on Claude Sonnet 5.5 now fails, and the error from Claude Sonnet 5.6 points to `"thinking.type.adaptive"` with `output_config.effort` set to `"low"`.